Widening sector coverage without admitting off-sector or unusable names takes an expansion followed by a filter. Each newly found competitor is validated, kept only if its `simple_industry` matches the target sector, and removed if it is unresolved or a subsidiary:

```
get_info_from_identifiers(identifiers=[new_competitors])
```

The candidates come from `get_competitors_from_identifiers(identifiers=[resolved_seeds], competitor_source="all")`, which is run solely on resolved, operating seed companies. Both calls belong to the universe-building step of funding-digest, a skill in the S&P Global plugin.